In Security posture on Claude Platform, the status `accepted_risk` records that someone accepted the risk of not meeting a security control. Anthropic's sample alert for it runs in a security information and event management (SIEM) system over stored Compliance API Activity Feed activities, and its purpose is to let a second person review the decision. The final condition drops automatic changes, which keep the status without being acceptances.

```sql
type == "org_security_control_attestation_updated"
AND status == "accepted_risk"
AND actor.type != "system_actor"
```